Developers following Gregor's setup guide keep writing back to ask where a menu is and whether they did the step correctly. He is the technical writer for an integrations product and wants to know what the guide lacks.

For how-to articles, the `/kb-article` skill in the customer-support plugin (Anthropic's knowledge-work-plugins repository) lists four best practices. Each step should start with a verb. The specific navigation path should be included, as in "Go to Settings > Integrations > API Keys". The article should mention what the user should see after each step, for example "You should see a green confirmation banner". And the steps should be tested by the writer or verified against a recent ticket resolution. Gregor's fix is to add full paths and expected results, then check the sequence himself or against a recently solved ticket.